# Troubleshooting Entra ID sign-in in Claude Desktop on 3P with Microsoft Foundry

**No Sign in with Microsoft page appears at first launch.** The page depends on `inferenceFoundryTenantId` and `inferenceFoundryClientId` being set and on `inferenceCredentialKind` being `interactive`. Check all three values.

**Sign-in cannot reach Microsoft.** The button starts a sign-in against `login.microsoftonline.com`, so allowing only the Foundry endpoint is not enough. Compare your network rules with the **Egress** section of the in-app configuration window, which includes both hosts when `inferenceFoundryResource` and `inferenceFoundryTenantId` are set. Behind a gateway, expect the gateway's host there instead of the resource host.

**A Conditional Access policy on device compliance, device management or token protection is not met.** The device-code and browser flows cannot satisfy these policies on their own. Set `inferenceFoundryAuthFlow` to `broker`, where the operating system's identity broker issues the token, after confirming that devices meet the broker's platform requirements.

**Users see an approval dialog.** `inferenceFoundryResource`, `inferenceFoundryTenantId` and `inferenceFoundryClientId` require user consent when a bootstrap server delivers them. The dialog is one-time, and whether it appears depends on how `bootstrapUrl` reached the device. The tenant ID, client ID and `inferenceFoundryAuthFlow` can also be set through an MDM profile or the Enterprise Admin Console.

**Developers' own Azure credentials or Foundry keys no longer sign Claude Code requests.** This is expected when the configuration is managed from the Enterprise Admin Console and developers sign in to the organization from Claude Code in the terminal. Claude Code 2.1.345 and later then signs them in with Entra ID, and their personal credentials and keys don't sign model requests. The exception is `inferenceFoundryAuthFlow` set to `broker` without browser sign-in allowed. Prepare in-app sign-in to the cloud provider before developers update.